Allowing `example.com` doesn't let a self-hosted Claude Managed Agents server connect to a Model Context Protocol (MCP) server at `mcp.example.com`, because subdomains are never included in a hostname entry. Write the full, exact hostname of the MCP server in the YAML settings file. Put it in the existing `mcp` section if the file has one. For a server at `tools.example.com`, the entry looks like this:

```yaml
mcp:
  allowed_hostnames:
    - tools.example.com
```

The setting shown is `mcp.allowed_hostnames`.